**Where did the separate chat and task areas go in our company's Claude Desktop?**

*Our IT team runs Claude Desktop on a third-party platform. After an update I see one Claude tab where I expected to pick between chatting and giving Claude a bigger job. Is something broken?*

Nothing is broken. You are seeing Unified Claude, which is on by default in current versions of Claude Desktop on third-party platforms (3P). Unified Claude gives you a single **Claude** tab that handles both quick chats and longer agentic tasks, so a short question and a multi-step job start from the same place. Code is not part of the merge and stays separate from the **Claude** tab.